Five Claude model families have members whose declined requests follow the same billing rules. Fable contributes `claude-fable-5`, `claude-fable-5-1` and `claude-fable-5-2`, and Mythos contributes `claude-mythos-5`, `claude-mythos-5-1` and `claude-mythos-5-2`. The Opus models are `claude-opus-5`, `claude-opus-5-5` and `claude-opus-5-6`. Sonnet adds `claude-sonnet-5-5` and `claude-sonnet-5-6`, while Haiku adds `claude-haiku-5-5`. Together these are the supported models for Claude Platform's refusals and fallback pricing, where fallback means retrying a declined request on another model.